**Shell script, cURL, Claude on `bedrock-runtime`. Which auth flags, in what order of steps?**

Load the credentials first, then let cURL sign with them. The `eval` line sets the AWS credential variables from your AWS CLI configuration, and three cURL options use them:

```bash
eval "$(aws configure export-credentials --format env)"

curl https://bedrock-runtime.us-west-2.amazonaws.com/model/global.anthropic.claude-opus-5-6/invoke \
  --aws-sigv4 "aws:amz:us-west-2:bedrock" \
  -u "$AWS_ACCESS_KEY_ID:$AWS_SECRET_ACCESS_KEY" \
  -H "x-amz-security-token: $AWS_SESSION_TOKEN" \
  -H "content-type: application/json" \
  -d '{
    "anthropic_version": "bedrock-2023-05-31",
    "max_tokens": 1024,
    "messages": [{"role": "user", "content": "Hello, world"}]
  }'
```

This targets Claude Opus 5.6 on Amazon Bedrock, which has a data retention requirement to meet first. If you switch to a model ID containing a colon, such as `global.anthropic.claude-haiku-4-5-20251001-v1:0`, use cURL 8.9.0 or later, which signs that path correctly.